Billing, API enablement, model access, tooling and quota all need attention on the Google side before Claude Code is pointed at a Google Cloud Platform (GCP) project. In practice, the GCP account has billing turned on, the project has the Agent Platform API enabled, and the wanted Claude models, such as Claude Sonnet 4.6, are accessible. The `gcloud` tool from the Google Cloud SDK is installed and configured, and the target region has quota allocated. Together these are the prerequisites for running Claude Code on Google Cloud's Agent Platform, previously named Vertex AI.